Per-member skill spend in a Claude Enterprise organization may add up to less than the single figure shown for that skill without any breakdown. The missing portion is spend assigned to a member and skill on a day when that pair had no counted usage, which grouped and filtered results leave out. It affects both `attributed_list_price` and `estimated_overage_spend`. The per-member view comes from `group_by[]=user_id`, where each row's overage estimate is that user's own, on Get Skill Usage (`GET /v1/organizations/analytics/skills`), a beta Claude API endpoint requiring the `read:analytics` scope.